# Troubleshooting: questions after updating a vault credential

These entries cover the beta Update a Credential endpoint, which modifies a credential stored in a vault.

**The token is missing from the response.** That is expected. Sensitive fields of a vault credential are never returned. For a static bearer credential, the example response shows this `auth` object and nothing more:

```json
"auth": {
  "mcp_server_url": "https://example-server.modelcontextprotocol.io/sse",
  "type": "static_bearer"
}
```

**I want to confirm that my new name and metadata were applied.** Compare the response with the request. In the example, a request that sent `"Example credential"` and `{"environment": "production"}` gets those values back in `display_name` and `metadata`. The same response has `archived_at` set to `null`, and its `created_at` and `updated_at` fields hold timestamps like `"2026-03-15T10:00:00Z"`.

**I can't see where the workspace goes on Google Cloud (Anthropic managed).** Look in the URL. The example for Claude Platform on AWS sends a header, `anthropic-workspace-id: $ANTHROPIC_AWS_WORKSPACE_ID`, but the Google Cloud example places the ID after `workspaces/` in the path. Compare your command with this pattern, which updates the name and metadata:

```bash
curl https://claude.googleapis.com/v1/projects/$ANTHROPIC_GOOGLE_CLOUD_PROJECT/locations/global/workspaces/$ANTHROPIC_GOOGLE_CLOUD_WORKSPACE_ID/invoke/v1/vaults/$VAULT_ID/credentials/$CREDENTIAL_ID \
    -H 'Content-Type: application/json' \
    -H 'anthropic-version: 2026-10-21' \
    -H 'anthropic-beta: managed-agents-2026-04-01' \
    -H "Authorization: Bearer $(gcloud auth application-default print-access-token)" \
    -d '{"display_name": "Example credential", "metadata": {"environment": "production"}}'
```

**An old metadata key is still there.** The `metadata` parameter works as a patch, so keys omitted from the request are kept. Set a key to null to delete it.